**Paying for Claude without a credit or debit card**

A person hoping to pay for Claude Pro, Max, or Ultra with something other than a card will find no alternative when subscribing on the web. The mobile apps follow separate rules: the Apple App Store sets the options for Claude for iOS, and Google Play sets them for Claude for Android. Anyone subscribing there should check what their app store allows. For web purchases, the accepted payment methods are limited to credit cards and debit cards.